The `/runbook` skill in Anthropic's Operations plugin lists three tips for writing runbooks, and the first is to be "painfully specific". It makes the point with a contrast. "Run the script" is not a step, according to the skill. The example it accepts as a step is "Run `python sync.py --prod --dry-run` from the ops server", which gives the full command and the machine to run it on.